For a bulk review that might end up on Luminance or Kira, the corporate-legal plugin in Anthropic's claude-for-legal repository recommends an order of work. The in-house review runs first and covers whatever it can handle. What remains afterward is passed to the outside platform by way of `ai-tool-handoff`. The skill that presents itself as the in-house first step, and gives this advice, is `tabular-review`.